**Briefing: The 15 Tools of the Addepar MCP Connector**

Addepar's MCP (Model Context Protocol) connector, Addepar MCP, appears on the Claude marketplace and brings portfolio data and intelligence into Claude. Investment professionals put questions to Claude in plain language, and the answers rest on their firm's Addepar data. The connector's listing names 15 tools. Eleven begin with `get_` and four begin with `search_`.

The eleven `get_` tools are:

```
get_all_entities
get_current_user
get_exposure
get_ownership_graph
get_performance_attribution
get_portfolio_attribute_metadata
get_portfolio_data
get_private_fund_cash_movements
get_transaction_attribute_metadata
get_transactions
get_upcoming_private_fund_capital_activity
```

The four `search_` tools are:

```
search_addepar_product_docs
search_entities
search_portfolio_query_attributes
search_transaction_query_attributes
```

The listing gives these tools by name only, and it describes the connector's uses separately. One such use concerns alternative investments: the connector helps a user understand alternatives exposure across capital calls, distributions, NAVs (net asset values) and unfunded commitments. Two tool names mention private funds, namely `get_private_fund_cash_movements` and `get_upcoming_private_fund_capital_activity`.

Three further uses are reviewing transactions, identifying trends across clients, and gathering the data needed to prepare for a quarterly review. Transactions appear in three tool names: `get_transactions`, `get_transaction_attribute_metadata` and `search_transaction_query_attributes`.